**Q: I'd like Claude to see a page's structure instead of working from screenshots alone. What do I return, and does it cover things below the fold?**

The browser use tool (`browser_toolset_20260801` on the Claude API) has `read_page` for this. Your application returns the page's accessibility tree as text and tags each element with a reference such as `[ref_2]`. How much is included depends on the optional `filter` input:

| `filter` | Elements returned |
| --- | --- |
| omitted | every visible element |
| `"interactive"` | visible interactive elements only |
| `"all"` | elements outside the viewport as well |

Content below the fold lies outside the viewport, so `"all"` is the setting that brings it in.